Mei has written data scripts in Python for years and reaches for the `requests` library whenever she needs to fetch something. Now she is adding a web lookup to an agent built with the Claude Agent SDK, and she is about to paste one of her usual calls into the tool function.

She should use an async client there. A Claude Agent SDK `@tool` handler is an `async def` function, and the code inside it should not block the event loop that runs asynchronous work. The Agent SDK workshop therefore recommends `httpx.AsyncClient` in place of `requests`:

```python
import httpx

async with httpx.AsyncClient() as client:
    resp = await client.get(
        "https://your-kb.example.com/api/search",
        params={"q": query},
    )
    results = resp.json()
```

Mei places this block inside her handler, where `query` holds the value read from the tool's arguments, and she keeps the `await` in front of `client.get`.